**The four trigger types**

The triggering guide in the plugin-dev plugin's agent-development skill names four trigger types and advises aiming for 2-4 scenarios that span them in a Claude Code agent file:

- **Explicit request:** the user directly asks for what the agent does.
- **Proactive triggering:** the assistant invokes the agent without an explicit ask, after relevant work.
- **Implicit request:** the user implies need without naming the agent.
- **Tool-usage pattern:** the agent should follow a particular tool-use pattern.